Why doesn't an overload partway through a Claude API stream show up as an HTTP error status? The 200 was returned when the stream began. From then on the API reports an error, such as one of type `overloaded_error`, through the stream itself, as an error event. Application code has to handle it without counting on the SDK to repeat the call, because the SDK doesn't retry the request.